**Editing an exported Claude Desktop configuration file**

When you edit a file exported from Claude Desktop's in-app configuration window on macOS or Windows, check whether a setting is listed under two names. In third-party (3P) deployments, six keys were renamed in 19.28495.0, and an export can hold both spellings, for example `coworkVmDiskSizeGB` and `workspaceVmDiskSizeGB`. Change both entries so that they match. Editing only the earlier one is not enough, because a non-blank value under the newer name, here `workspaceVmDiskSizeGB`, is the one the app uses.